To tell which license a Claude TypeScript platform package carries, look at that package's own version: the change from MIT to Apache 2.0 arrives with its 1.0.0 release. In the migration to API version `2026-10-21`, this holds for five packages, namely `@anthropic-ai/aws-sdk`, `@anthropic-ai/bedrock-sdk`, `@anthropic-ai/foundry-sdk`, `@anthropic-ai/google-cloud-sdk`, and `@anthropic-ai/vertex-sdk`.